**Model and platform checks for script-driven tool calls**

A team running its agent on Claude Haiku 4.5 can't have Claude call tools from a script in a code execution container, because that model lacks support for the feature. Teams on other models should also check where their requests go. The Claude API qualifies, Claude Platform on AWS qualifies, and on Microsoft Foundry the qualifying deployments are those hosted on Anthropic. The feature with these availability conditions is programmatic tool calling, which keeps tool results out of Claude's input tokens.